**PostHog plugin: slash commands for dashboards, surveys and AI usage**

The PostHog plugin for Claude Code ships with 12 slash commands, and three of them deal with dashboards, surveys and AI usage:

```
/posthog:dashboards
/posthog:surveys
/posthog:llm-analytics
```

Dashboard administration is the job of `/posthog:dashboards`. User surveys are handled by `/posthog:surveys`, and `/posthog:llm-analytics` is for AI usage tracking. They sit alongside other commands in the set, such as `/posthog:flags` and `/posthog:errors`.